**Which Claude Cowork plugin fits people operations work**

An HR team's work ranges widely: filling open roles, bringing new hires on board, running performance reviews, analyzing compensation and giving guidance on policy. One plugin for Claude Cowork is built to streamline all five of these areas, and it is called Human Resources. Users whose plugins are managed by an admin might find that it hasn't been made available to them yet.